**Q: I assumed the cookbook's PDF step just tells Claude a topic and lets it write the report. Is that how the `pdf` Skill is prompted there?**

It supplies far more than a topic. In the Claude Cookbook notebook "Claude Skills for financial applications" (October 15, 2025, Python), the prompt for Anthropic's `pdf` Skill writes out the document's full text under headings such as EXECUTIVE SUMMARY, KEY METRICS and NEXT STEPS, then ends with a formatting instruction. A shortened excerpt:

```text
KEY METRICS
- Revenue: $3.2M (15% QoQ growth)
- Customer Base: 850 active customers
NEXT STEPS
- Expand pipeline to include predictive analytics
Format as a professional technical document.
```

The full prompt also has PIPELINE COMPONENTS and AUTOMATION BENEFITS headings, each with its content written in.